**What is Mintlify, and why does it show up on Anthropic's Claude Marketplace?**

Mintlify is a knowledge platform. Companies use it to create and share documentation and internal knowledge with three audiences: their customers, their internal teams, and AI agents. It appears on the Claude Marketplace (claude.com/marketplace) because Claude powers its assistant and its agent, and the listing there describes it as a "Self-Updating Documentation Platform" powered by Claude. The listing's tagline reads: "Give customers and their AI agents accurate answers from documentation that updates itself."